A data engineer's import step crashes because it treats the reply as a bare list of records. She is loading an inventory of what her retail group's staff have published with Claude, using the List Code Artifacts endpoint of Anthropic's Compliance API (`GET /v1/compliance/apps/code/artifacts`). A successful 200 response is a JSON object with three top-level fields, and the records sit inside one of them:

- `data` is the array of Artifact objects for this page.
- `has_more` is a boolean that says whether `next_page` is set.
- `next_page` is the pagination token for the following page, a string or null.

Her fix is to iterate over `data` and send `next_page` back as the `page` query parameter. `has_more` may be true even when the next page turns out empty, so she continues until `next_page` is absent.